Making completion for the Claude API's `ant` CLI last from one PowerShell session to the next is a matter of appending the generated script to `$PROFILE` with `>>`. Turning it on without that step uses a pipe into `Out-String` and then `Invoke-Expression`.

```powershell
# Enable completion
ant '@completion' pwsh | Out-String | Invoke-Expression

# Persist across sessions
ant '@completion' pwsh >> $PROFILE
```

Both lines begin with the same generator, `ant '@completion' pwsh`, where `@completion` is quoted and the shell is named `pwsh`.